Two situations explain an Access Transparency event with no index in the beta transparency log: your organization was not enrolled at the time, or the event predates the log's creation. An event missing `transparency_log_leaf_index` outside those situations is unexpected, yet it does not fail the run, and the exit status can still be `0`. To find such cases, read the run's summary or `--json` output, where `axt-verify` lists these events under the outcome Not logged.